**Reference: tokens and keys of a Claude Enterprise MCP tunnel**

Each secret in an MCP tunnel supports a particular protection, and certain combinations of secrets defeat the tunnel's encryption.

**Connect token.** It authenticates the first layer, the outbound TLS connection from your tunnel client, which keeps the tunnel's requests away from clients that have no valid token. A thief with this token alone can redirect requests to their own tunnel client, where the requests can fail, but can't read their contents.

**Setup token.** Revoke it once setup is finished, whether the install uses Helm or Docker Compose. Paired with a connect token, it lets an attacker add a certificate authority (CA) of their own.

**Private keys.** The keys of your CA and of the proxy's server certificate stay with your organization. They underpin the second layer, the TLS session from Anthropic to your proxy, which stops intermediate networks and systems from reading or changing MCP payloads. Anthropic validates the server certificate against the tunnel's unrevoked, unexpired CA certificates and won't connect to a tunnel without a CA certificate.

**OAuth tokens.** They belong to the third layer, sign-in on each MCP server, which guards tools against unauthorized use by traffic that has reached the server.

**Combinations that allow impersonation.** The TLS session offers no defense against an attacker who poses as your proxy. Any one of these sets is enough to run a proxy that Anthropic trusts and read requests, OAuth tokens included:

1. A connect token with a setup token.
2. A connect token with either private key.
3. The account of an Owner or Primary Owner. These roles can create both tokens, so the claude.ai session suffices with nothing else.